Small icons, buttons and text on a web page sometimes need a closer look than a full screenshot gives. For that purpose the Claude Messages API has a browser action that crops a screenshot to a chosen viewport region and returns it enlarged. Positions for the crop are measured in viewport pixels, the frame that a full screenshot also uses. The action is named `zoom`, and the type describing its input is `BrowserZoomInput`.

```json
{ "region": [0, 0, 200, 80] }
```